A closing is two weeks away, and Rafael, a paralegal, has received signed statements from the tenants, a year-end accounting of shared building costs, and the records of what each tenant was charged. All of these depend on what the leases say, and he needs to know whether they agree with them.

That comparison is one of the jobs the Claude marketplace listing gives for CREparser Deal Review, a connector that can be added to Claude. It checks three kinds of documents against the leases they rely on: estoppel certificates, CAM (common area maintenance) reconciliations and tenant ledgers. The lease serves as the reference in each case. Rafael then approves or flags each item, and the listing says that every figure links to the highlighted passage or spreadsheet cells it came from.